`customers.json` holds the surface signals for account A-2201 (Pelledryn Data Sciences) in the account-intelligence breakout of Anthropic's Agent SDK workshop, and all four of them are positive. Usage is up 40% quarter over quarter, and 22 of 25 seats are active. The December quarterly business review (QBR) was positive, with the platform described as "essential to their workflow". There are zero open support tickets. These signals do not include the executive sponsor's departure, which is buried in `tickets.json`.